Planning the next quarter, the tech lead of a ski-resort trip planner asks which dependencies have an expiry date. One does: the app sends its Claude API requests to `claude-opus-4-5`.

Claude Opus 4.5 (full ID `claude-opus-4-5-20251101`) is deprecated, meaning that it is retiring soon, and its retirement date is 2027-01-22. The suggested replacement is Claude Opus 5.6, so the Python setting should change before that date:

```python
# was: PLANNER_MODEL = "claude-opus-4-5"
PLANNER_MODEL = "claude-opus-5-6"
```

The Jan 22, 2027 date holds for the Claude API, Claude Platform on AWS, Claude Models on Google Cloud (Anthropic managed) and Microsoft Foundry. A deployment on Amazon Bedrock or on Claude Models on Google Cloud (Google managed) follows that provider's own schedule.